A cheesemaker's aging-room tracker files its agent's notes in folder-like names by cave and wheel. The dashboard tile "Notes for cave 2" pulls the entire collection, filters names in the browser, and reports a total that doesn't match the number of actual notes.

ListMemories in Claude Managed Agents (beta) addresses both problems. It lists the memories, meaning text documents, in a memory store and accepts two filters, `path_prefix` and `depth`, so the request can target one cave:

```
GET /v1/memory_stores/{memory_store_id}/memories?path_prefix=/cave-2/
anthropic-beta: agent-memory-2026-07-22
```

The miscount comes from the result type. Items are of the union type `Memory | MemoryPrefix`, so a returned item is not necessarily a memory document. The tile has to tell the two kinds apart and count only `Memory` items, and the same check belongs before any code that reads a note's `content`.